Getting an edit to take effect in the OpenShell quickstart for Claude Managed Agents depends on what was edited. A new session is what picks up a policy change, since `policy.yaml` is read by `on-work.sh` whenever a sandbox is created. An image change takes two steps: restarting `./start.sh` rebuilds from the `Dockerfile`, and a new session follows. Changes to the agent itself are published as a new agent version by running `ant apply --yes .` after editing `agents/openshell-demo.md`.